Designers using an escape-room brainstorming tool report that Claude occasionally has no idea what the room's theme is. It happens only after a network retry, where a fallback function rebuilds `messages` from the newest turns alone.

The tool relies on on-demand compaction, a beta of the Claude API enabled by the `compact-2026-09-04` header, where a signed `compaction` block carries the summary of earlier turns. The retry path omits that block. Such a request can go through with no error at all, and Claude simply never sees the summary.

Models with preserved thinking lose more from the omission. Thinking generated since the history was swapped for the block becomes invalid, and so does earlier thinking, unless the complete history is sent again. The fallback function should put the block at the front of `messages` on every request, retries included, and keep the beta header.